Someone who wants to plan a trip inside Claude and receive an interactive itinerary can find a plugin for that purpose in the Claude marketplace. Its listing says that the plans it produces are fitted to where the traveler is going, the time of year and the traveler's own preferences, and it describes the itineraries as rich and interactive. The plugin is called TravExp, and its page is claude.com/marketplace/plugins/travexp.